`APIResponse` is the object that the Anthropic Python SDK returns from methods called through `.with_raw_response`, the property that gives access to the raw HTTP response. Its `.http_response` attribute holds the `httpx2.Response`. The async client, `AsyncAnthropic`, returns an `AsyncAPIResponse` from the same calls, and four of its methods must be awaited: `.parse()`, `.read()`, `.text()`, and `.json()`.

```python
from anthropic import Anthropic

client = Anthropic()

response = client.messages.with_raw_response.create(
    max_tokens=1024,
    messages=[{"role": "user", "content": "Hello, Claude"}],
    model="claude-opus-5-6",
)
print(response.http_response)  # httpx2.Response
```